Because an inline review comment is rendered directly in Markdown, a code link that contains a shell command such as `$(git rev-parse HEAD)` in place of the commit hash will not work. The complete git sha has to be written out in the URL, as it is in this link:

```
https://github.com/anthropics/claude-code/blob/c21d3c10bc8e898b7ac1a2d745bdc9bc4e423afe/package.json#L10-L15
```

This requirement is among the instructions that Claude gets from `/code-review`, the pull request review command of the code-review plugin in anthropics/claude-plugins-official.